**I still use an interactive page from a chat I abandoned. Will I lose it when the chat expires?**

Not in Claude Desktop on third-party (3P) 20.10192.0 or later. A live artifact (interactive page), design, or deck from an automatically deleted chat stays if you or Claude opened or changed it within the `chatSessionRetentionDays` period. It is deleted once nobody has done so for that period. Earlier versions delete it with the chat, even in use.

While a scheduled task's run is due or under way, these artifacts stay up to 30 days longer. Version 20.12914.0 or later also keeps them, within the same 30 days, after a run fails or starts without one of the task's folders or your bootstrap server's settings, until a run of that task ends well.